**Network changes for a download that keeps failing**

A network rule that covers only browsers leaves out Claude Desktop on third-party (3P), whose workspace bundle and Claude CLI binary downloads are made by the app and follow the app's own proxy settings. The fix is to extend access to Claude Desktop itself. Traffic inspection needs attention too: if a secure web gateway or proxy examines these transfers, the files must come through whole and unmodified. Both changes apply to one host, `downloads.claude.ai`.